A team that routes Claude Code GitHub Actions through its own cloud account may want a ceiling on run length and spending. Whether inference goes to Amazon Bedrock (`use_bedrock: "true"`), Google Cloud's Agent Platform (`use_vertex: "true"`), or Microsoft Foundry (`use_foundry: "true"`), the control is identical. Open the workflow file, find the `anthropics/claude-code-action` step, and extend its `claude_args` value, for example `claude_args: '--model claude-sonnet-5'`, with the `--max-turns` flag.